**`analytics.connectors.list` and `analytics.plugins.list` (Anthropic Python SDK)**

`client.organization.analytics.connectors.list(**params)` lists an organization's connector analytics. It calls GET /v1/organizations/analytics/connectors and returns `SyncPageCursor[AnalyticsConnectorActivity]`. Its sibling in the Anthropic Python SDK, `client.organization.analytics.plugins.list(**params)`, does the same for plugins: it calls GET /v1/organizations/analytics/plugins and returns `SyncPageCursor[AnalyticsPluginActivity]`. Both accept keyword parameters, written here as `**params`, on the SDK client `client`.

```python
connectors = client.organization.analytics.connectors.list(**params)
plugins = client.organization.analytics.plugins.list(**params)
```